**Claude's part and the buyer's part in supplier-quote-request**

Within the Claude for Manufacturing plugin, found in Anthropic's `claude-plugins-official` repository on GitHub, `supplier-quote-request` handles outbound requests for quote (RFQs), in which the plant asks suppliers for a price rather than answering a customer's request for one. The skill splits the work between Claude and the plant's buyer. Claude is told to draft, track, compute and recommend, while sending and deciding stay with the buyer.

| Stage | What the skill tells Claude to do | What the buyer does |
|---|---|---|
| Candidates | Take them from the approved supplier list and loudly flag unapproved and single-source suppliers | Receives those flags |
| Package | Assemble it and list what is missing | Releases it |
| Outreach | Write one email draft per supplier | Sends every email |
| Follow-up | Track responses against the due date and write chase drafts | Sends the chase emails |
| Bids | Read each into the supplier-bid shape and list every field not supplied | Can paste bids in |
| Comparison | Compute it in code, per quantity break, with source references | Receives the comparison |
| Outcome | Recommend with reasons, then record who decided and when | Makes the decision |

Three prohibitions mark the edge of Claude's role: the skill "never sends, never awards, and never closes on a quiet supplier." A supplier that stays silent past the due date gets a chase draft, not a closed file. The skill's compatibility statement puts the same boundary from the buyer's side: "Nothing goes to a supplier, and nothing is awarded or ordered, except by the buyer."